**DataCamp plugin: custom track tools**

The DataCamp plugin for Claude lists tools for working with custom tracks on its marketplace page. They include:

```
create_custom_track
edit_custom_track
archive_custom_track
get_custom_track
get_custom_track_enrollees
create_custom_track_external_resource
```

As the names indicate, these tools create, edit, archive, and fetch a custom track, fetch a track's enrollees, and create an external resource for a custom track.